**Q: How do I block unknown keys in a Zod tool input?**

Call `.strict()` on the object schema. The Node/TypeScript guide in the mcp-builder skill of the anthropics/skills repository, which covers v1 of `@modelcontextprotocol/sdk` and is for projects already on v1, uses `.strict()` to forbid extra fields, meaning fields that the `z.object()` schema does not declare. The call goes at the end, after the closing parenthesis of `z.object()`:

```typescript
import { z } from "zod";

const CreateUserSchema = z.object({
  name: z.string().min(1, "Name is required"),
  email: z.string().email("Invalid email format")
}).strict();  // Use .strict() to forbid extra fields
```

With this schema, `name` and `email` are the only permitted fields.